**What moved to Admin settings → Capabilities → Remote sessions**

An admin who opens Admin settings, then Capabilities, then Remote sessions finds a switch that was relocated there on September 22, 2026. A link on the Claude Code admin page offers another route to it. The move was part of the Claude Code 2.1.280 release and concerned Claude Code on the web. The relocated switch is the admin on/off setting for Routines.